**Clearing out test documents after experimenting with Skills**

A developer who has been trying Agent Skills on the Claude API may want to see which files exist, when each was created, and get rid of one that is no longer wanted. The Files API handles both tasks in the Python SDK. Names and creation times appear as `filename` and `created_at` while iterating `client.files.list()`, and removal by ID goes through `client.files.delete`.

```python
client = anthropic.Anthropic()
for file in client.files.list():
    print(file.created_at, file.filename)

file_id = "file_011CNha8iCJcU1wXNR6q4V8w"
client.files.delete(file_id=file_id)
```